Every token in a prompt has to be processed, and every token in a reply has to be generated, so long prompts and long replies both add to the wait on the Claude API. Cutting either one speeds up the response, provided that performance stays high. A developer might need to try several versions before clarity, quality and token count are in balance. This latency technique is called optimizing prompt and output length.